# Troubleshooting: Claude Desktop offers only the claude.ai sign-in on a Claude for Government device

**Symptom.** Claude Desktop opens to the claude.ai sign-in screen, with no option to sign in with the organization.

**Meaning.** A fresh install connects to claude.ai. The bootstrap address, set in a managed profile as `bootstrapUrl`, tells the app where to reach Claude for Government. This screen means that the configuration never reached the app.

**Causes to rule out**

1. The device management system did not deliver the profile.
2. A key name is misspelled.
3. The value is in the wrong location or has the wrong registry type.
4. The app was not relaunched after the change.
5. On a Mac, `bootstrapUrl` is absent from the computer-level profile.
6. The profile sets a key such as `desktopHome` or an `otlp*` telemetry key but has no `bootstrapUrl`. This produces the screen even on a device that was set up in the app's own configuration window.

**Fix.** Verify delivery in the management console, then generate a diagnostic report from **Help**, **Troubleshooting**, **Generate Diagnostic Report**. If the profile lacks `bootstrapUrl`, add it or remove the profile. If a Mac has both a user-level and a computer-level profile, copy all keys into the computer-level one. Fully quit and reopen the app afterward.

**A related finding.** The report or `main.log` may show "Managed configuration is invalid; local settings are disabled until it is fixed". Here the app detected a managed profile but could read none of its values. The diagnostic report lists what failed to parse, so correct those entries and redeploy the profile.